# Questions and Answers About the Slack Plugin

**Who is the Slack plugin for?**
Its entry in the claude.com plugin marketplace presents it as a set of Slack AI tools for both users and developers. The plugin supports interacting with a workspace via the Slack MCP server, and it supplies skills for developing Slack apps.

**What are its key capabilities?**
They include generating summaries and digests of channels, surfacing discussions, drafting announcements and standups, and composing and editing messages that will be sent to Slack.

**What has to happen before someone can use it?**
A Slack workspace has to be connected. After that, the person interacts naturally with channels and conversations.

**Does the user have to manage authentication or Slack formatting?**
According to the marketplace listing, the Slack plugin takes care of three things automatically: authentication, permissions and Slack formatting.

**How does the listing describe the plugin's effect on Slack?**
The listing claims that the plugin makes Slack the interactive layer in which agent insights become work that the team can see. It attributes this to the Slack-native search and messaging intelligence that the plugin embeds.